**`disableAllHooks` and mods**

The Claude Code setting `disableAllHooks` also stops mods, which are plugins whose code registers hooks. Which mods stop depends on where the key is set. In managed settings, the mods in every installed plugin stop, your organization's included. In any other settings file, the mods you installed stop and your organization's mods keep running. Mods built into Claude Code keep running in both cases, and each of them has its own switch.